High conversion volume is the condition for the attribution model that the `/performance-report` skill in Anthropic's marketing plugin rates as giving the most accurate representation. An algorithm studies conversion patterns and distributes credit among marketing touchpoints accordingly, but without a significant amount of data the outcome is not statistically meaningful. This approach is called data-driven attribution.